**Where to see installs and error rates for a published plugin**

After a plugin is published in Anthropic's directory, its developer can see how it is being installed and run, along with its versions and the rate at which errors occur. These figures are in the developer portal at claude.ai/directory/manage. Open the plugin from **Submissions**, and installs, versions, runs, and error rates appear on its **Usage** tab.